**Q: I submitted a message batch with the Anthropic Python SDK and have its ID. When I call `retrieve`, I get a `MessageBatch` back. Which call gives me the individual responses?**

Use `client.messages.batches.results(message_batch_id)`. It calls GET `/v1/messages/batches/{message_batch_id}/results` and returns a `JSONLDecoder[MessageBatchIndividualResponse]`, a JSONL decoder whose item type is `MessageBatchIndividualResponse`.

```python
results = client.messages.batches.results(message_batch_id)
# JSONLDecoder[MessageBatchIndividualResponse]
```

The method you were calling, `client.messages.batches.retrieve(message_batch_id)`, goes to the shorter path `/v1/messages/batches/{message_batch_id}` and returns the `MessageBatch` object. Both methods take the same ID, but `results` adds `/results` to the URL and comes back with the decoder type instead.